A second-grade teacher needs sorting cards that cut out at an exact size, along with a wall poster in very large type. Neither behaves like a worksheet.

The `k12-lesson-plan-creation` skill (anthropics/k12-teacher-skills) reserves its `lesson.json` pipeline for the lesson's document set: pages a student or teacher reads or writes on. On the Word path, an artifact whose value depends on its form, such as exact card dimensions for cutting or poster-scale type, is made outside that pipeline. It becomes its own file in whatever format produces the best version, for example a print-ready PDF. On the canvas, such an artifact is another artboard.

Two rules keep her cards tied to the lesson. Any content they share with other pages comes from `shared`, the registry in `lesson.json`, so pages can't drift. The file is also named in the lesson's Materials like any other page.